**Q: What's `transcripts[].object_key` for? I noticed it in a Safety Case file.**

It tells you where a flagged message's Transcript is located in your workspace's Case bucket. The field is useful when the Safety Cases API can't read a flagged message: if the workspace has a Case bucket, take the value of `transcripts[].object_key` from the Safety Case file and look for the Transcript at that location in the bucket.

A Transcript may not exist for the message, in which case your own logs are what you investigate with. Whichever route you take, Transcript or logs, respond to the Safety Case within its 7 days.